While wiring up a recipe-costing app, a Go developer wants Claude's working files to stay in place between requests. She tries assigning a bare string to the request field for it and expects to need the beta client. Neither guess matches the Anthropic Go SDK. On the Claude Messages API, the `Container` field of `anthropic.MessageNewParams` identifies or configures the container used with code execution, and its type is the union `anthropic.MessageCreateParamsContainerUnion`. The `OfContainers` variant loads Agent Skills and can carry a container `ID` beside them. The `OfString` variant passes back a container id when no skills are in use. Both are non-beta and work on `client.Messages.New`.

```go
withSkills := anthropic.MessageCreateParamsContainerUnion{
    OfContainers: &anthropic.ContainerParams{Skills: skills},
}
idOnly := anthropic.MessageCreateParamsContainerUnion{
    OfString: anthropic.String(id),
}
```

In this code `skills` is a `[]anthropic.SkillParams` and `id` is an earlier response's `Container.ID`. The recipe app uses no skills, so `idOnly` fits.